When a team wants Claude to work in AWS or GCP from Slack, the admin's aim is to permit the needed work and nothing wider. The way to do that is to choose the tightest policy that still covers the job and attach it to an IAM principal made only for the agent. A dedicated IAM principal of this kind is the recommended identity for connecting cloud APIs to Claude Tag.